One helper function in a genealogy site's admin tool sets `limit=1000` for every Claude usage query, whichever endpoint it calls. The developer assumed the parameter worked the same way everywhere.

It counts different things. On the beta Usage and Cost Analytics endpoints (`/v1/organizations/analytics/usage` and `/v1/organizations/analytics/cost`), `limit` counts rows, with a default of 20 and a maximum of 1,000. On the legacy Admin API reports, `usage_report/messages` and `cost_report`, it counts time buckets:

| Bucket width | Default | Maximum |
| --- | --- | --- |
| `1d` | 7 | 31 |
| `1h` | 24 | 168 |
| `1m` | 60 | 1,440 |

A value of 1,000 exceeds the legacy maximum for daily and hourly buckets, and `cost_report` is daily. The helper should choose its limit per endpoint and, in both cases, follow `next_page` while `has_more` is true.